**Q: Batches and agent sessions get stored by Anthropic even when we use EFS. Does stored mean it becomes training data for Claude?**

No. Anthropic does not train Claude models on enterprise data unless it has explicit permission.

Storage is a separate question from training. In a workspace that uses Enterprise Frontier Safeguards (EFS, in beta), Anthropic does store Batch API prompts and responses for up to 29 days, and it stores the data of Claude Managed Agents sessions, so neither is eligible for Zero Data Retention. Training on enterprise data still requires explicit permission.